**Condition syntax in Claude Approvals**

A condition in `.claude/approvals.yml` is `true`, `false`, or one double-quoted string. The string has a name on the left: either a fact, which comes from the pull request or its repository, or a classifier. `"pr/files_changed > 50"` tests a fact, while `claude/code_review = pass` and `repo/change_risk <= medium` read classifiers. The operators are `=`, `!=`, `<`, `<=`, `>`, and `>=`. Parts are joined with `AND` and `OR` in capitals, and mixing the two calls for parentheses.

```yaml
if: "claude/code_review = pass AND repo/change_risk <= medium"
```